Overwritten engagement data in a Zoom Contact Center web integration points to a problem with how state is keyed. In the diagnosis offered by the partner-built Zoom plugin in Anthropic's knowledge-work-plugins repository, in its Contact Center web troubleshooting guide, the state has been kept under a global key. The correction is to save state separately for each engagement key and restore it the same way, which means keying it by `engagementId`.